Streaming is left off the list of latency changes for any Claude API caller whose responses nobody watches as they come in. Its main effect is on the wait a person feels, with less effect on total time, so an unwatched caller has little to gain from it. The lever is reserved for code that does not yet stream and has someone looking at the output while it arrives.